**The nested builders in Claude's Java SDK confuse me. In what order do they go when my tool returns text that should be cached?**

Read them from the inside out. `BetaCacheControlEphemeral` is the prompt caching marker, and it goes into a `BetaTextBlockParam` together with your text. `Block.ofText` wraps that text block, `List.of` holds it, and `Content.ofBlocks` produces the value that a runnable tool returns to the Java SDK's beta tool runner:

```java
return BetaToolResultBlockParam.Content.ofBlocks(List.of(
    BetaToolResultBlockParam.Content.Block.ofText(
        BetaTextBlockParam.builder()
            .text(largeResult)
            .cacheControl(BetaCacheControlEphemeral.builder().build())
            .build())));
```

`largeResult` is the `String` you want cached, such as a long document. The marker lands on the inner text block because the Java runner currently has no support for `cache_control` on the outer `tool_result` block.